**An accounting plugin in the Claude marketplace**

Someone browsing the Claude marketplace on claude.com for accounting will find a plugin whose tagline reads "Super simple AI native accounting". That plugin is named stub, written in lowercase. The tagline is how the listing presents the product, and next to it sit an "Add to Claude" link and a roster of tools covering items like bank accounts, journal entries and sales tax.